Server-managed settings that deliver a `prependPlugins` list without `sec-default@builtin` don't remove Claude Code's built-in guard right away. The guard, a policy mod loaded ahead of the mods users install, stays loaded until the server confirms the settings for the session. To verify that a mod's skipped hooks now run, whether the guard was removed or the mod was made the organization's own, open `/plugin` in a session on a machine with v2.1.299 or later and check that the note about hooks not running is gone.